**Missing admin sections for a Claude Enterprise member**

A member in a Claude Enterprise custom role may notice that an admin section a colleague mentions doesn't appear for them at all. Nothing is broken in that case. When a member lacks permission for an area, the section is left out completely rather than displayed in a locked state. Organization settings is limited to whatever that person's admin permissions include.